**`connector_text` blocks**

`connector_text` is a content block holding the text that some Claude API responses have between tool calls. In server-side fallback (beta), it is grouped with `thinking` and `redacted_thinking` when a turn is sent back: after a refusal partway through a stream, any of the three that comes before the last `fallback` block is left out. The same types positioned after the last `fallback` block, which marks the final handover between models, are kept.